**Telling the writer what to make and the grader what to check**

Setting up self-checking work in a Claude Managed Agents session requires informing two agents. The writer agent needs a description of what to deliver, and the grader needs a rubric stating what counts as done and how to verify it. Both reach the session together through a single event. That event, which belongs to the Outcomes feature and the Managed Agents beta, is `user.define_outcome`.